The Claude Code native install for Windows has a PowerShell command and a CMD command, and two errors reveal a mismatch with the open shell. `The token '&&' is not a valid statement separator` means you are in PowerShell, so run:

```powershell
irm https://claude.ai/install.ps1 | iex
```

`'irm' is not recognized as an internal or external command` means you are in CMD, so run:

```batch
curl -fsSL https://claude.ai/install.cmd -o install.cmd && install.cmd && del install.cmd
```